**`ANTHROPIC_API_KEY` is already exported in my shell. Is passing it to the Ruby client redundant?**

Yes. The Anthropic Ruby SDK looks in the `ANTHROPIC_API_KEY` environment variable by default, so spelling out the `api_key` argument only restates what the client would do anyway. These two lines build equivalent clients for the Claude API:

```ruby
anthropic = Anthropic::Client.new(api_key: ENV["ANTHROPIC_API_KEY"])

anthropic = Anthropic::Client.new
```

The class is `Anthropic::Client` in both cases. The shorter form depends on the variable having exactly that name, and the longer form makes the key's origin visible to anyone who reads the code.